**Worked example: four text editor results in the Claude Messages API**

A `POST /v1/messages` response reports the `text_editor_code_execution` server tool in blocks of type `text_editor_code_execution_tool_result`. Each block has a `tool_use_id` and a `content` object of one of four types. The samples below show only that inner `content`, with illustrative values.

A view result returns the `content` string and a `file_type`, which is `"text"`, `"image"` or `"pdf"`. Its three numeric fields, `num_lines`, `start_line` and `total_lines`, can each be null.

```json
{"type": "text_editor_code_execution_view_result", "content": "a = 1\nb = 2\n",
 "file_type": "text", "num_lines": 2, "start_line": 1, "total_lines": 2}
```

A create result is the smallest, with one boolean named `is_file_update`.

```json
{"type": "text_editor_code_execution_create_result", "is_file_update": false}
```

A string replacement result has `lines`, an array of strings, and the numbers `new_lines`, `new_start`, `old_lines` and `old_start`. All five fields are nullable.

```json
{"type": "text_editor_code_execution_str_replace_result", "lines": ["b = 3"],
 "new_lines": 1, "new_start": 2, "old_lines": 1, "old_start": 2}
```

The fourth type is the error, which pairs an `error_code` with an `error_message` that is a string or null.

```json
{"type": "text_editor_code_execution_tool_result_error",
 "error_code": "file_not_found", "error_message": null}
```

Besides `file_not_found`, the code can be `invalid_tool_input`, `unavailable`, `too_many_requests` or `execution_time_exceeded`. A client that renders editor activity therefore needs four branches on the inner `type`: view, create, string replacement and error. The view, string replacement and error branches all have to accept null values.